**How the `release-notes` skill shapes its output**

`release-notes`, an example skill in the skills reference of the claude-code-setup plugin (anthropics/claude-plugins-official), turns the commits since the last git tag into release notes. Once the commit list has been injected, its SKILL.md gives Claude four instructions that govern how the notes are organized, worded and formatted:

```yaml
Generate release notes:
1. Group commits by type (feat, fix, docs, etc.)
2. Write user-friendly descriptions
3. Highlight breaking changes
4. Format as markdown
```